**Which Zoom plugin skills to use for an Electron embed, and in what order**

To embed Zoom meetings in a desktop Electron application, the Zoom plugin for Claude points to two of its skills in sequence. It starts with `meeting-sdk/electron` and then moves to `zoom-oauth`. The partner-built plugin, found in the anthropics/knowledge-work-plugins GitHub repository, calls such an ordered sequence a skill chain, and this particular two-step chain belongs to the use case named Electron Meeting Embed.